To analyze portfolio data and reporting inside Claude, a user can add a marketplace plugin that links Claude to permission-aware portfolio monitoring and reporting data. Access follows the signed-in person, so any workspace or dataset that the authenticated user cannot reach is also out of Claude's reach. The plugin that provides this connection is Lumonic, listed in the Claude marketplace.